In a shared spreadsheet, three developers of a library-catalogue system note by hand each time someone alters their Claude agent. Rows get forgotten, and nobody trusts the dates any more.

The spreadsheet duplicates something Claude Managed Agents already keeps. Every update that changes an agent creates a new version, and those versions can be listed. In the PHP SDK, under the `beta` namespace, pass the agent ID to `$client->beta->agents->versions->list()` and walk through the result with `->pagingEachItem()`:

```php
foreach ($client->beta->agents->versions->list($agent->id)->pagingEachItem() as $version) {
    echo "Version {$version->version}: {$version->updatedAt->format(DateTimeInterface::ATOM)}\n";
}
```

Each entry exposes `->version`, which identifies the version, and `->updatedAt`, its timestamp. The loop above prints one line per version with both values, which covers what the team was tracking manually.